Before reworking his team's agent, engineering lead Marcus wants a worked example with a known answer to compare approaches against.

The Claude Cookbook guide on Programmatic Tool Calling (PTC), published November 24, 2025, offers one. PTC lets Claude write code that calls tools in the Code Execution environment, and the guide first runs a baseline with regular tool calling. Its mock team expense API has three functions: `get_team_members`, `get_expenses` and `get_custom_budget`.

In that baseline, `claude-sonnet-4-6` analyzed Q3 approved travel expenses for eight engineers, ENG001 to ENG008. It reported three above the standard $5,000 quarterly travel budget: Alice Chen (ENG001) at $6,753.62, Carol White (ENG003) at $6,483.49 and Grace Taylor (ENG007) at $5,289.35. The run took 4 API calls, 110,473 tokens and 35.38 seconds.

To follow along, Marcus needs Python 3.11 or higher, an Anthropic API key and Anthropic Python SDK 0.72 or later.